**`messages` in a conversation that uses the advisor**

`messages` carries the conversation history in a Claude API request. When the request offers the advisor tool (beta `advisor-tool-2026-03-01`), through which the responding model consults another Claude model, each follow-up turn should append the previous `response.content` to `messages` in full. That includes any `advisor_tool_result` blocks, which hold the outcome of a consultation. They are left in place along with the other blocks of the response.